Retrieval augmented generation (RAG), which passes retrieved external information to a language model along with the query, can be particularly useful for tasks that need up-to-date information, domain-specific knowledge, or explicit citation of sources. It gives the model access to information beyond its training data. Reliance on memorization drops, factual accuracy improves, and the response is better grounded in evidence. The technique is not unique to Claude.